**I raised MCP_TIMEOUT so my long-running tool calls get more time. That's the right variable, isn't it?**

No, the two limits are separate in the Claude Agent SDK. `MCP_TIMEOUT` controls the connection timeout, meaning how long an MCP (Model Context Protocol) server gets to start and connect. To change how long a running tool call may take, set the `MCP_TOOL_TIMEOUT` environment variable.

TypeScript offers a narrower control too. For an SDK MCP server, the kind that runs in-process with your application, pass `timeout` to `createSdkMcpServer()`. That sets the tool-call limit for that single server.